Three pieces of code fall to a developer who condenses Claude conversations without the API's beta compaction features: a call that produces the summary, a prompt for that call, and logic that rewrites the history. The developer also chooses when it runs, needs no header or parameter, and submits the summary as their own message. This do-it-yourself summarizer is worth choosing if it already exists and swaps the full history for the summary.